**`notifications/events/active` in push mode**

`notifications/events/active` is the notification that carries the gap signal in push mode of the Model Context Protocol Events extension (SEP-3415, created 2026-10-05). Push mode uses `events/stream`, a long-lived request that delivers events as notifications. When events were skipped, the notification has this form:

```
notifications/events/active {cursor:<fresh>, truncated:true, _meta.subscriptionId}
```

The server sends it initially, and sends it again mid-stream if a gap occurs. The `cursor` is the fresh position in the event stream. Delivery then continues on the same stream.